**Q: If I keep a notes file next to my agents in `.claude/agents/`, will Claude Code try to load it as a subagent?**

Not if it has no `name` in its frontmatter. Claude Code regards such a file as documentation stored beside your agents and skips it. This holds for project, user, and managed `agents` directories, and for one under a directory added with `--add-dir`.

A second rule can catch a real subagent by accident. The opening `---` must be the very first line of the file. When it isn't, Claude Code reads the file as having no frontmatter and treats it as documentation too. A working file starts like this:

```yaml
---
name: code-reviewer
description: Reviews code for quality and best practices
---
```